Code with Claude: Extended San Francisco, Anthropic's May 7, 2026 event, listed talks from outside companies on its agenda. They included "Do agents dream of data models?" from Hex, "Claude and Sol the trophy tomato" from AutonCorp, "Evals for subjective, stateful agents" from Descript, and "Claude & the self-driving company" from Fleet AI. Another session, "Building AI-native: What three founders bet on and what they'd change," had speakers from Clay, Emergent, CFO Silvia (ProCap Financial) and Sequoia Capital.